**A teammate says async tools in Claude Managed Agents are a free switch with no impact on our client code. True? And what do they buy us?**

Your teammate is mistaken about the client. Turning on async tools changes how your client answers tool calls, so read the "Async tools in Claude Managed Agents" guide before you enable them, and review the code that responds to tool calls.

As for the benefit, async tools let the agent keep working and respond to messages while its tool calls are still running. If a user sends a follow-up during a slow tool call, the agent can reply to it. The option is turned on through `async_tools` when you create the session. Claude Managed Agents is in beta.